**Q: If the corporate-legal `/tabular-review` spot-check finds one bad quote, it just fixes that cell and moves on, doesn't it?**

It goes further than that. The `/tabular-review` skill in Anthropic's claude-for-legal repository checks stored quotes against the original documents. When a quote turns out to be composed, paraphrased or reconstructed, or cannot be located at the cited span, Claude is told to downgrade that cell to `needs_review` (a human must decide) and put `quote_mismatch` in its notes. It then flags the whole column and expands the spot-check to the rest of that column instead of assuming the other rows are clean. The skill's reasoning is that a single fabricated quote is enough to justify widening the check.